# How to let Claude Code continue when you leave a question unanswered

When Claude needs a decision in Claude Code, it can use the `AskUserQuestion` tool to show you a multiple-choice question. By default that question stays open until you respond. If you often step away mid-task, you can give these questions an expiry.

**1. Choose a duration.** The `askUserQuestionTimeout` setting takes `60s`, `5m`, or `10m`.

**2. Set it.** Either open `/config` and change the **Question auto-continue timeout** row, or add the setting to your user `settings.json`:

```json
{
  "askUserQuestionTimeout": "5m"
}
```

**3. Know what expiry does.** After five minutes with no input, the dialog closes by itself. Any options you had already selected are submitted, and Claude is told that you may be away from your keyboard. Claude then goes ahead on its own judgment and can ask the question again later.

**4. Keep a question open when you need more time.** A countdown appears for the final 20 seconds, and any keypress restarts the timer. The timer also doesn't count down while your terminal reports that its window is focused.

**Where the setting has no effect.** A question still waits for your answer if Claude asks it in a background session, in screen reader mode, or while the session is connected to Remote Control. The timeout covers only the multiple-choice questions from `AskUserQuestion`.